"I sign in to the Claude Console every day, so why isn't my plan paying for these calls?" The question comes from a developer whose parking-garage help bot reaches Claude through a cloud platform, which she uses together with the Claude Console. Her Claude Max plan includes monthly API credits, and the balance never moves.

Using the Console alongside a cloud platform doesn't carry the credits over. The API credits included with Claude Max, Ultra, and Team plans can only be used on the Claude Platform, and they cover no cloud platform.

To spend her $100 USD a month, she sends the bot's requests to the Claude API in the Console organization linked to her plan. Claude Managed Agents, the Claude Agent SDK, and the playground are covered there too. Traffic left on the cloud platform can't draw on the credits.